Covered Models carry their own retention rule on Claude in Microsoft Foundry: 30-day data retention is required unless the customer qualifies to use them with zero data retention. Legacy zero data retention (Legacy ZDR) on the Azure subscription doesn't answer the qualification question by itself. A customer whose subscription already has Legacy ZDR should still ask the Anthropic account team whether they qualify for these models.